How does a connector get reviewed when the Claude Console won't accept the submission because of a data setting? The question comes up in sign-up from your connector, the beta Signing in with Claude feature behind the **Continue with Claude** dialog box. If the Console organization has HIPAA readiness, a customer-managed encryption key, zero data retention, or a similar data setting, skip the Console submission and get in touch with Anthropic support.